**How does a Claude Code mod know whether `$.env.set` worked?**

Check the value it resolves with. Claude Code 2.1.301 (October 15, 2026) changed a mod's `$.env.set` to resolve with one of two shapes.

When the variable has been set or unset, the result is an empty object:

```
{}
```

When the write is not made, the result carries a `deny` field that says why:

```
{ deny }
```

Because both outcomes arrive as a resolved value, the call resolving does not prove that the variable changed. Have the mod look for `deny` in the result before assuming that the write went through.